# Worked example: turning one NDA review into `/nda-first-review`

A lawyer has used Claude to review a counterparty's NDA against her team's playbook, the document that holds their standard positions. The chat sits in a Claude project that stores the playbook files. She wants a skill, which teaches Claude to do one task her team's way.

**Saving.** Staying in the chat where the review took place, she sends:

```
Save the way you did this review as a skill named nda-first-review, so any reviewer on my team can run it on a new NDA. Keep every step and its order. The skill must never send, sign, or forward anything.
```

When Claude finishes, she saves the skill.

**What it captures.** The resulting skill reviews an inbound NDA against the team playbook. It starts by reading the entire agreement, including schedules, from the side of the receiving party. It then works through the playbook positions. For each, it quotes the clause with its section number, states whether the clause meets the position, and assigns a risk rating.

Two outcomes get special handling. Where the draft deviates, the review supplies the fallback wording and one plain-English line for the deal team. Where the draft has nothing on a position, the review says "no clause found" and names the sections that were read.

**Testing.** She tests the skill once. She opens a new chat in the NDA playbook project, attaches the NDA she just reviewed, types `/nda-first-review`, and compares the new review with the original. When the next NDA comes in, she repeats that routine with the new draft attached.